**Telling which kind of identity a usage row belongs to**

Usage in a row of the Claude API's beta organization Analytics data is attributed to an identity, and that identity can be of four kinds. A user is labeled `"user_actor"`, a service account `"service_account_actor"`, a federated actor `"federated_actor"`, and an API actor `"api_actor"`. The type that defines these four labels is called `BetaAnalyticsActorType`.

```
BetaAnalyticsActorType = "api_actor" or "federated_actor" or "service_account_actor" or "user_actor"
```